The tokenizer behind a Claude model determines how much text 1M tokens represents. On the current tokenizer, introduced with Claude Opus 4.7, 1M tokens is roughly 555k words, or about 2.5M Unicode characters. Models that came before it fit about 750k words in the same 1M tokens. For a smaller size, the published estimate is that 200k tokens is roughly 150k words. All of these figures are approximations.